`agentforce-generate` is a skill in the Agentforce ADLC plugin, which is listed in the Claude marketplace. It works with Agentforce Agent Script, the contents of `.agent` files, to build, modify, audit, repair, optimize, debug and deploy agents. Its triggers include a user creating, reviewing or changing `.agent` files or `aiAuthoringBundle` metadata.